The Defender Advantage Fund (0xDAF), launched by Anthropic on August 21, 2026, provides $35 million in Claude credits to organizations helping open-source maintainers secure their software. Anthropic's rationale is that open-source projects are often maintained by volunteers or nonprofit foundations, who may lack the resources or personnel to defend them comprehensively against attack. The fund started with a small number of larger pilot grants to learn what works and scales best, and Anthropic said it would share details on initial recipients in the coming weeks.